"I'm on your list, so why am I refused?" a librarian wrote to the maker of a reading-list recommender. The maker had entered `name+test@example.com`, while the librarian's Claude account uses `name@example.com`.

The recommender uses Linked billing, in beta on the Claude API, which lets customers link their organizations to an app and pay Anthropic for requests billed to them. Before the app is live, only people on its **Test users** list can link, and each entry must match the Claude account's email address exactly. Letter case is the one thing that doesn't matter, so `Name@Example.com` matches `name@example.com`. A plus alias counts as a different address. The maker should put `name@example.com` on the list in the Claude Console, click **Add**, and then click **Save changes**.